An Enterprise organization in Claude may want only certain people to publish a design system, delete one, or choose the organization default. Admins on Enterprise plans can reserve each of those actions for specific users. A design system is the beta feature (Pro, Max, Team, and Enterprise) that stores a brand's colors, typography, components, and layout patterns, and the place to manage design systems in Claude is Settings > Design systems.